**Worked example: a federation profile combined with environment variables**

A container uses the Anthropic SDK with Workload Identity Federation (WIF), in which an identity provider's JWT is exchanged for a short-lived Anthropic token. Its settings live in a profile, a named configuration file, saved as `<config_dir>/configs/staging-profile.json`:

```json
{
  "version": "1.0",
  "authentication": {
    "type": "oidc_federation",
    "federation_rule_id": "fdrl_...",
    "identity_token": {
      "source": "file",
      "path": "/var/run/secrets/anthropic.com/token"
    }
  },
  "organization_id": "<organization UUID>"
}
```

The container exports two variables:

```bash
export ANTHROPIC_PROFILE="staging-profile"
export ANTHROPIC_WORKSPACE_ID="wrkspc_..."
```

With no constructor credential, `ANTHROPIC_API_KEY` or `ANTHROPIC_AUTH_TOKEN` present, the SDK loads the file that `ANTHROPIC_PROFILE` names. That variable ranks above the federation environment variables. A misspelled name that matches no profile would produce an error, with no fallback to another credential source.

This profile has no `workspace_id`, so the environment fills it from `ANTHROPIC_WORKSPACE_ID`. Had the file set `workspace_id` itself, the variable would not have replaced it, because environment values never override fields that a profile states explicitly.

The minted token is scoped to the workspace that the variable named. Reaching a second workspace takes a fresh exchange.

An engineer can run the `ant` CLI against the same profile by passing it with `--profile`. That flag sits outside the SDK's usual precedence. With the latest version of `ant`, those API requests ignore `ANTHROPIC_API_KEY`, `ANTHROPIC_AUTH_TOKEN` and `ANTHROPIC_BASE_URL`, so a key left in the engineer's shell does not displace the profile.